A funding desk trader wants to compare the financing rate implied by a Gilt future with the rate at which the market finances bonds, and asks where an automated analysis would get that market rate.

The `/analyze-bond-basis` command of the LSEG Financial Analytics Plugin, a partner-built plugin in Anthropic's anthropics/financial-services repository, deals with this in its fourth step. It tells Claude to call `interest_rate_curve` for the future's currency in two stages, list and then calculate. The short-end rate from that curve serves as a repo proxy. Claude is then told to compute the implied repo rate and compare it with market repo.

The trader should read the comparison knowing that the repo input is a proxy taken from the curve's short end. The implied repo comparison appears at the top of the command's report.